An install count of 21,924 was displayed on the Claude marketplace page of a plugin built for Laravel development. That plugin is described there as an MCP server that assists with Artisan commands, Eloquent queries, routing, migrations, and framework-specific code generation in Laravel applications. The listing that carried the 21,924 figure was the one for Laravel Boost.